Ben, a network administrator at a food distributor, proved last week that the company owns its email domain and ticked the task off. Today a warehouse supervisor signed up for Claude with a work address and landed in an account that Ben cannot manage.

In Claude Enterprise, verifying a domain and claiming it are separate steps. Verifying proves that the organization owns the domain. Claiming routes everyone signing in with that domain's address into the organization, so every future sign-up on the domain lands inside its controls. Ben has done only the first.

To turn claiming on, he also needs organization creation on the domain restricted, single sign-on enforced (not just configured) and provisioning live. Claiming cannot be reversed, so he should forewarn members with personal accounts. The help center's domain-claiming and account-migration articles carry the exact steps.